A community college instructor has one afternoon to teach local shop owners about AI, and he is torn between a slide presentation and having everyone open their laptops.

Anthropic's experience on the Claude SMB Tour favors the laptops. Lina Ochman, Anthropic's Head of U.S. SMB, reported in September 2026 that time on the keyboard with someone nearby to help was what closed the gap in AI fluency, the ability to understand and use AI well. Once an owner built a first workflow, she wrote, that owner felt empowered to keep building and, in turn, to deploy production agents. For most attendees, a few hours of guided practice was enough to go beyond using a chatbot and run multi-step tasks. Each tour stop paired fluency training with a hands-on Claude Cowork session in which roughly 100 owners automated something real in their business.